The Fantastical plugin in the Claude marketplace provides five tools for working with Fantastical for Mac. Its listing names them in this order:

- `queryCalendars`
- `queryCalendarItems`
- `createCalendarItem`
- `deleteCalendarItem`
- `modifyCalendarItem`

Two of the names begin with "query", while the other three begin with "create", "delete" and "modify". The plugin as a whole is described as reading events and tasks, creating new items, making basic edits and deleting items.